**`/pdf-viewer:fill-form` and signature fields**

`/pdf-viewer:fill-form`, in Anthropic's PDF Viewer plugin, notes that signature fields on a PDF form are usually separate from the text fields. It therefore tells Claude to fill the text first and then hand off to `/pdf-viewer:sign`, the command that places a signature image on the page. In its W-9 example, Claude says: "The signature line is still blank — want to add your signature with `/pdf-viewer:sign`?"